**I have leftover logs when I abort a job. Where do they go?**

*Claude Messages API, async tool. My export job produced some lines that I never sent before I killed it.*

Put them in the middle of the `failed` result that ends the call. Its `content` has three parts, in this order: what identifies the work (such as the job ID), any output that you haven't sent yet, and a fixed closing text.

```json
{
  "type": "tool_result",
  "tool_use_id": "toolu_07",
  "content": "Job 31: exported 4 of 9 tables. This tool call was stopped before it finished. Its outcome is unknown.",
  "status": "failed"
}
```

The closing text is exactly `This tool call was stopped before it finished. Its outcome is unknown.` Remember that this result doesn't stop the job, so your code has to do that.